**My TypeScript agent had `compactionControl: { enabled: true, contextTokenThreshold: 100_000 }`. What's the one-to-one translation on `@anthropic-ai/sdk` 1.0.0?**

Delete that option and describe the same threshold as server-side compaction, where the Claude API summarizes the conversation itself. It is a beta, so two parameters replace the one:

```typescript
const runner = client.beta.messages.toolRunner({
  // ...
  betas: ["compact-2026-01-12"],
  context_management: {
    edits: [{ type: "compact_20260112", trigger: { type: "input_tokens", value: 100_000 } }]
  }
});
```

`betas` enables the feature, the `compact_20260112` edit requests compaction, and the number that lived in `contextTokenThreshold` moves to `trigger.value`, measured in input tokens. Your 100,000 carries over unchanged. A threshold below 50,000 tokens would have to be raised, because 50,000 is the minimum trigger value.